Adding a second Google Cloud project to Claude Models on Google Cloud (Anthropic managed) means running setup again for it. The repeat skips step 1, subscribing in Google Cloud Marketplace, and begins at step 2, where you turn on `claude.googleapis.com` and `anthropic-managed-claude.cloudpartnerservices.goog`:

```bash
gcloud services enable claude.googleapis.com \
  anthropic-managed-claude.cloudpartnerservices.goog \
  --project=my-project-id
```

The first project's setup doesn't carry over, since every project gets a separate Anthropic organization.